If all an agent needs is a model choice, a plain string such as `"claude-opus-5-6"` covers it when creating the agent in the Claude Managed Agents beta. Once `speed`, `effort` or `inference_geo` must be set as well, the string gives way to an object that holds the model ID under `id` and any of those optional keys beside it. Either form goes in the `model` field of the CreateAgent body, which cannot be omitted.